Content blocks of type `"fallback"` record the switch points in a response from the Claude API's beta server-side refusal fallbacks, which re-run a declined request on another model. The response holds one such block for every model that ran and declined during the turn. The Python SDK exposes the two sides as `from_` (with a trailing underscore) and `to`:

```python
for block in response.content:
    if block.type == "fallback":
        print(f"{block.from_.model} declined; {block.to.model} continued")
```

Sticky turns carry no `fallback` block, so this loop prints nothing for them. Determining which model served a turn relies on `response.usage.iterations` instead.